**The identifier that remains after an employee's account is gone**

Once a Claude Enterprise account is deleted, the Compliance API stops showing that person's email on local sessions, the ones run on users' machines: `user.email_address` becomes `null`. The same happens when the person is no longer in any organization the Compliance Access Key can read. A session with no associated workspace separately reports `workspace_id` as `null`. One value is present on every session object regardless, including after deletion, and that is `user.id`.